**Staying put instead of switching back**

A conversation that has moved to a second model after a refusal remains there in Claude Platform's retry pattern. The move is not a detour for a single request: the application continues the exchange with the model that received the retry. Keeping the conversation in place is the last step, following refusal detection in the developer's own code and the resend. Together these steps make up the example "Retrying a refused request on another model."